**Retrieving and printing the two best-matching chunks**

To see which stored text chunks best match a question, the retrieval-augmented generation (RAG) example in Claude Academy's course "Claude with Google Cloud's Vertex AI" finishes by asking its vector store for two results. They come back as pairs of a document and a cosine distance score, and a Python loop prints each score followed by the first 200 characters of the chunk's text. The lookup takes the question's embedding (its numerical vector) and is done by `search` on `store`, an instance of the course's custom `VectorIndex` class:

```python
results = store.search(user_embedding, 2)

for doc, distance in results:
    print(distance, "\n", doc["content"][0:200], "\n")
```